The checklist on a Sign in with Claude OAuth app's page (beta) in the Claude Console includes a **Prove your domain** step. There you can set the app's homepage and obtain the DNS record ahead of publishing. Doing it early pays off because publishing can ask for that record as evidence that you control the app's domain, and a DNS change can need as long as 48 hours to take effect. Begin well before the day the app has to be live.